A service running on Kubernetes can authenticate to the Claude API with a short-lived OIDC token in place of a static key that lasts a long time. Tokens from Okta, SPIFFE, Microsoft Entra ID, GitHub Actions, Google Cloud, AWS IAM, and other identity providers work too. The developer's part is to define issuers and federation rules in the Claude Console, while exchanging and refreshing tokens is left to the SDK. This mechanism, launched May 4, 2026, is Workload Identity Federation.